Twenty-one tools prefixed `get_` and three prefixed `post_` make up the tool list on one Claude marketplace page for managing event attendees, sessions, exhibitors, and meetings. The three in the smaller group are `post_session_store`, `post_sessionTime_store`, and `post_room_store`, each ending in `_store`. That page is the listing for the RainFocus connector, which connects Claude to RainFocus-powered events.